On a knowledge site for ceramic artists, questions about crawling, crazing, and cone temperatures bring back articles that merely share everyday words. The developer, who passes the retrieved articles to Claude through the Claude API, suspects that the model matching questions to articles has seen little pottery writing.

The matching is done with text embeddings, numerical representations of text used to measure semantic similarity. Anthropic does not offer an embedding model, so that model comes from an outside provider, and its training dataset is one factor in choosing among providers. Two properties matter: how large the dataset is and how relevant it is to the domain being embedded. Larger or more domain-specific data generally produces better in-domain embeddings.

The developer should ask each candidate vendor, Voyage AI by MongoDB among them, about both properties. Voyage AI's domain-specific models include `voyage-finance-2` for finance and `voyage-law-2` for legal text.